**Q: New to this. I'm using Claude in Chrome from a Claude Code cloud session and it can't reach my browser. I belong to two organizations, if that matters. Does it?**

It can matter. The Claude in Chrome extension must be signed in to the same organization you're using for the cloud session. Claude Code 2.1.293, released October 7, 2026, improved the Claude in Chrome message that appears in cloud sessions when the browser can't be reached. For someone who belongs to more than one organization, the message was changed to say that the extension must be signed in to the same one, and to explain how to change that. Check which organization the extension is signed in to, and follow the steps in the message if it differs.